A finance controller at a logistics firm wants a predictable ceiling on what Claude costs in Slack each month. His plan was to track each employee's seat in a spreadsheet.

Seats are the wrong thing to track. Claude Tag, which is Claude working in Slack channels on Team and Enterprise plans, pays for channel work out of the organization's usage balance, not out of individual seats. The control he needs is the Claude Tag monthly spend limit, which caps how much of that balance Claude Tag may use in a month.

One kind of traffic sits outside the cap. When a member has connected a Claude account, that member's one-to-one direct messages with Claude run on their own claude.ai account, and the spend limit doesn't apply to them. This exception is specific to members with a connected account.